A company may want developers to reach Claude in Amazon Bedrock using their existing corporate login. In that flow, requests are signed with temporary credentials from AWS STS, obtained after the developer authenticates with the identity provider and assumes a role. A session cannot run longer than 12 hours. Among the three authentication paths that Claude in Amazon Bedrock supports, this federated one is known as IAM assumed roles.